A freelance contractor still has broad rights in the AWS account of a pet-sitting marketplace, left over from a migration. Now a developer wants to place the bucket for the Claude assistant's safety data in that same account.

With Enterprise Frontier Safeguards (EFS, in beta) customer-owned storage, it matters who else works in the hosting account. Either of two things gives a person reach into the bucket: being able to create IAM roles, or holding wide Amazon S3 and AWS KMS permissions. Anyone in that position can read the Transcripts and Safety Case files, delete files, and cut off Anthropic's access.

The contractor has both, so the developer should review those rights or choose another account. Anthropic recommends a dedicated account that holds only this bucket and that no other Anthropic organization has used for customer-owned storage.